**Are background subagents counted if they outlast the final turn?**

*I send one prompt with the Claude Agent SDK (single message input mode), and my agent leaves subagents running in the background after its last reply. Does their cost show up?*

It depends on whether they finish. In single message input mode, Claude Code waits for background subagents that are still running when the final turn ends. If they complete, the last `result` message includes their work in `total_cost_usd`, `duration_api_ms`, and `modelUsage` (`model_usage` in Python). If Claude Code stops them first, for example on reaching the wait cap, those same fields can leave out what the subagents spent after the final turn. In that case the reported figures may be lower than the actual usage.